Most plant assets have no instrumentation, according to Anthropic's Claude for Manufacturing plugin, so a failed machine very commonly has no sensor readings. History, notes, photos and the manual carry the diagnosis instead, and the lack of sensor evidence is stated plainly. An export that misses the failure window must be reported as missing it, and readings from nearby periods are not used for reasoning. These rules come from the plugin's breakdown-diagnosis skill, which calls the no-sensor case "the normal run, not a degraded one."